Shipping a component or feature that tests only the happy path is blocked in the Verifiable React sample from Anthropic's anthropics/cwc-workshops repository. The rule is a minimum of one adversarial edge case for each registered unit, and the file that enforces it is `matrix.test.ts`. Such edge cases are written as fixtures (named, reproducible render configurations) and are known as probe fixtures, because they carry the flag `probe: true`.